A market research developer upgrades her agent so that it can spread survey analysis across many agents in the background. The update succeeds. She goes back to the conversation she has had open since morning, asks for the big parallel job, and finds that the agent still can't do it.

The update worked, but that conversation predates it. In Claude Managed Agents (beta), changing an agent's `multiagent` block from the `coordinator` type to `multiagent_20261001` leaves existing sessions untouched. Her morning session still has the `coordinator` setup, which can't start workflow runs, the background programs that run many agents and combine their results.

To use the new block, she creates a session after the update and describes the work in a `user.message`. The order matters for testing as well: update the agent first, create the session second, and judge the new configuration only from that newer session.